**Why does `target.user_id` go missing on some Plugin shares?**

*My code reads `user_id` from every share and breaks on some of them. Doesn't each share belong to a person?*

Not every share does. In the Claude Plugins API (Claude Enterprise only), each PluginShare returned by `GET /v1/organizations/plugins/{plugin_id}/shares` has a `target` that takes one of three shapes, told apart by its `type`:

- `"organization"` means every member of the organization and carries no ID field.
- `"rbac_group"` means one RBAC Group and includes `rbac_group_id`.
- `"organization_member"` means one member and includes `user_id`, that member's User ID.

Branch on `target.type` before reading an ID. If you want only shares with individual members, request `target_type=organization_member`.